**Incident review exercise: a settings edit on Kubernetes that did more than intended**

In this hypothetical case, an operator of self-hosted Claude Managed Agents edited the `server.config` value in the team's Helm values file, which is where the server's YAML settings live on Kubernetes. Four mistakes followed.

**An unquoted value.** The operator typed the text `0123` without quotes. Text resembling a number or boolean must be quoted, as `"0123"`. Unquoted, it can keep the server from starting, or Helm can alter it without reporting an error.

**The wrong archive.** The operator ran Helm from the newest archive on their laptop. The values set neither `image.tag` nor `image.reference`, so the chart deployed the image of its own release. That can upgrade the servers and the database without the backup that an upgrade calls for. A settings change belongs in the top directory of the installed release's archive.

**A forgotten override.** One `--set` value from the original install was omitted. Helm can drop any values file or `--set` value that is left out, so all of those in current use must be appended to this command:

```bash
helm upgrade cma-server kubernetes/server/chart --namespace cma-server --wait
```

**An ignored rollout failure.** The operator restarted the servers and checked the result correctly:

```bash
kubectl -n cma-server rollout restart deployment -l anthropic.com/role=server
kubectl -n cma-server rollout status deployment -l anthropic.com/role=server --timeout=5m
```

The status check failed, but the old servers were still running, so the fix was postponed to Monday. That delay is unsafe. When new servers can't start, the old ones hold the previous settings only until they restart, so the failure needs fixing immediately.